Hana administers Claude Enterprise at a design firm and finds that too many workspaces are open to the entire company. She wants to stop that, but teams still need to collaborate.

The setting she needs is "Public projects". A project is a workspace with its own persistent context and files. Turning "Public projects" off makes every existing public project private, and no one can make a new project public. The change reaches current work: anyone who wasn't added to one of those projects loses access to it. Hana should expect that staff who relied on open access will need to be added. Collaboration continues, because sharing with named people or groups still works. Sharing a project with a group is in beta, so the granularity Hana sees may differ from what another organization has.